Training has finished, and a developmental biologist wants to see whether cells from her two technologies now sit together and whether her cell types still hold apart. She needs clusters and a plot for lab meeting.

The fourth and last step of the sysVI (System Variational Inference) workflow, in the scvi-tools skill of Anthropic's bio-research plugin, extracts the trained model's latent representation and builds on it:

```python
adata.obsm["X_integrated"] = model.get_latent_representation()

sc.pp.neighbors(adata, use_rep="X_integrated")
sc.tl.umap(adata)
sc.tl.leiden(adata)

sc.pl.umap(adata, color=["system", "leiden", "cell_type"])
```

The representation is stored as `X_integrated`, and `use_rep` makes the neighbor calculation use it. UMAP provides the visualization and Leiden the clustering. The final line is the integration check: it colors the UMAP by `system` (the technology label added during data preparation), by Leiden cluster and by cell type.